High-stakes advice from an AI assistant calls for careful scrutiny, because a response can seem correct and still be badly wrong. Anthropic applies this caution to its own assistant, Claude, which occasionally gives incorrect or misleading answers, a behavior called hallucination. The guidance for users has two parts: examine Claude's high-stakes advice closely, and avoid depending on Claude alone as the single source of truth.